`access: "read_write"`, the default on a Claude Managed Agents `memory_store` resource, allows the agent to create, edit and delete files under the store's mount. A memory store (public beta) keeps text documents across sessions. The agent's writes are persisted to the store, and they produce memory versions (immutable `memver_...` snapshots of each mutation) just as host-side `memories.update` calls do. On self-hosted sandboxes, which use a synced local copy, other sessions see the writes only after a sync.